**Q: Anthropic's example rescue-branch hook for the Claude Code self-hosted runner calls a little `g()` function instead of plain git. Is that just to save typing?**

No, it's a safety measure. That `post-session` hook, which saves uncommitted work after a session ends, defines:

```bash
g() { git -c core.fsmonitor=false -c core.hooksPath=/dev/null \
        -c commit.gpgsign=false "$@"; }
```

The `-c` overrides beat repo-local settings, so fsmonitor, hook-path and gpg-program config written by the session can't execute code with the hook's privileges. As a side effect, `-c commit.gpgsign=false` leaves the rescue commits unsigned when the runner uses `--configure-git`.

The protection is partial. Repo-local `credential.helper` and `pushurl` still apply, and on a runner before v2.1.280 `core.sshCommand` does too, so be careful before giving the push a credential. Self-hosted environments are in public beta for Team and Enterprise plans.